An event-ticketing company runs Claude account login on a live app whose homepage is on `example.com`. It is launching an organizer portal at `organizers.example.com` on Friday and needs logins to return there without an approval delay.

Sign in with Claude, currently in beta, allows that. On a live OAuth app, adding a redirect URI (the address that the browser returns to after sign-in) starts no review when it falls under the same proven domain as the homepage or as a registered redirect URI. A proven domain is one verified with a DNS TXT record, and it covers its subdomains.

Two things must be on a proven domain: the new URI and the homepage. If `example.com` reads **Proven** in the Claude Console, both conditions hold, and the ticketing company can register the portal's address without sending the app back to review.